The `tres-asset-balance-validation` skill in the TRES Finance plugin for Claude Code explains why it avoids adding up native token balances across chains before comparing TRES with DeBank: doing so blindly creates false discrepancies. If Ethereum ETH matches perfectly but Arbitrum ETH has a gap, the combined total masks the Ethereum match and produces a single misleading delta. Matching per chain preserves granularity.